A freelancer's Windows program waits half a minute for Zoom sign-in and then gives up. On an earlier build it got past sign-in but stalled while entering the meeting. The Zoom plugin's Windows message loop guide links both symptoms: with the Zoom Windows SDK, authentication timeouts are usually caused by a missing message loop, and meeting join timeouts are the same issue. The SDK posts its replies as Windows messages, and an app that does not process them never sees the callback. The remedy is to pump messages inside every wait, after `SDKAuth` and after `Join` alike:

```cpp
MSG msg;
while (PeekMessage(&msg, NULL, 0, 0, PM_REMOVE)) {
    TranslateMessage(&msg);
    DispatchMessage(&msg);
}
```

The guide says "usually", so a missing loop is the most common cause of an authentication timeout rather than the only one.